**Q: If my `PreToolUse` hook in the Claude Agent SDK returns `{}`, that counts as approving the tool call, right?**

No. An empty object means the hook makes no decision, and normal permissions apply to the tool call. The hook has neither approved nor denied anything. That makes `{}` the natural return value for calls your hook has no opinion about. A hook that guards `.env` files, for example, returns `permissionDecision: "deny"` inside `hookSpecificOutput` for a matching path and `{}` for every other path. The behavior is the same in Python (`return {}`) and TypeScript (`return {};`):

```python
async def no_opinion(input_data, tool_use_id, context):
    # Empty object: no decision, normal permissions apply
    return {}
```